A supervising professor at a housing clinic faces the same trouble every May: her students graduate or move on, and the eviction cases they were handling are still open. She wants one predictable place where the knowledge about each case is written down before the students leave.

The legal-clinic plugin (Claude for Law School Clinics), in Anthropic's claude-for-legal GitHub repository, keeps that knowledge in its `handoffs/` directory. The directory holds end-of-semester case handoff memos. It has one folder per semester, and each folder holds one handoff memo per active case.

```
handoffs/
├── _README.md
└── [YYYY-semester]/
    ├── _summary.md
    ├── [case-id].md
    └── ...
```

The arrangement fits how clinics work, since students turn over every semester. To find what was passed along on a case, she opens that semester's folder and reads the case's memo.